**Q: I saw something called komoot in the Claude marketplace. What is it for?**

komoot is a service that helps people discover outdoor routes and points of interest near any location, and the entry you saw is its connector for Claude. A connector links Claude to an outside service so that Claude can draw on what that service offers during a conversation. The marketplace listing carries the tagline "Discover outdoor routes and highlights", which names the two kinds of things it finds. Routes are the ones people hike, cycle, run or ride on a mountain bike. Highlights are individual places worth reaching, such as a viewpoint or a waterfall. The listing has an "Add to Claude" button for setting the connector up.